When Claude's GitHub App starts reaching another repository in a GitHub organization, a Claude Tag Bundle can already cover it without an edit. This happens when one of the Bundle's lists has an entry made of the organization name followed by `/*`, known as an `owner/*` entry. With `acme-labs/*`, for instance, the Bundle covers whatever the App reaches in `acme-labs`, now or later. Bundle lists are managed through the Claude Tag API, which is in beta for Claude Enterprise organizations only.